Rahul supports a finance team whose chats with Claude for Excel run for hours. He wants to know when the add-in shortened a long conversation on its own and how much it removed.

The custom OpenTelemetry collector for Claude for M365, available to Claude Enterprise organizations and direct-provider deployments, receives an `agent.compaction` span for each automatic summarization as context nears the window limit. It is a child of `agent.query`, the turn's root span, with SpanKind `CLIENT`.

Rahul reads `compaction.pre_tokens` and `compaction.post_tokens` for the token counts before and after, `compaction.tokens_saved` for the difference, and the Boolean `compaction.success`. The attribute `compaction.trigger` gives the timing: `reactive` means that the request was too long, and `proactive` means that the summary ran ahead of that. The span also carries `office.platform` and `office.version`, so he can group results by Office setup.